**Still on `claude-sonnet-4-6` or `claude-haiku-4-5-20251001`?**

An application built on either of these 4.x models is using a model that works with Claude's two-model consultation feature, and the same goes for `claude-opus-4-6`, `claude-opus-4-7` and `claude-opus-4-8`. The full supported set spans the Haiku, Sonnet, Opus, Mythos and Fable families. Two supported IDs cannot be combined at will, however: the executor that does the work and the advisor that guides it have to be a valid pair. The feature is the advisor tool, in beta.